**Streaming refusals on Claude Platform**

Streaming refusals describe how a streamed Claude response ends when streaming classifiers halt it over a possible policy violation: the response closes with `stop_reason` set to `"refusal"`. They relate to message streaming, the Messages API feature in which a response reaches the client piece by piece, as server-sent events, while generation is still under way.